When several Slack channels or workspaces should share the same set of GitHub repositories, an Owner or Claude Tag admin can group those repositories in a Claude Tag bundle instead of picking them for each place separately. Which channels can use the repositories depends on the places the bundle is applied to. To find or start one, go to claude.ai/admin-settings/claude-tag (**Organization settings > Claude Tag**) and look under **Claude's access** for the **Bundles** tab, where **Add** creates a new bundle.